**Which Flutter module do I actually use to start up the Zoom Video SDK and join a session?**

That is `native_zoom_videosdk`. The Video SDK Flutter module map in the partner-built Zoom plugin (part of the anthropics/knowledge-work-plugins repository) lists it as one of two core modules and assigns it session init, join and leave. The other core module is `native_zoom_videosdk_event_listener`, which holds the EventType constants.

The division of labor between the two is simple. For initializing, entering a session or exiting one, the Zoom plugin's map points to `native_zoom_videosdk`. For the EventType constants, it points to `native_zoom_videosdk_event_listener`. The map places helpers for media and sessions, along with models and enums, in separate groups outside that core pair.